Does turning a feature on mean buying bigger servers? The owner of a small agency that checks client websites for broken links wonders. On her self-hosted Claude Managed Agents server, an agent sometimes writes a script that starts a dozen agents, one per site, and collects their reports.

Those are dynamic workflows, which are in beta and on by default. The signal for sizing up is how close runs come to the concurrency ceiling, and how often. With the default `scheduler.max_concurrent_turns`, each server runs at most 128 workflow agents at once. Runs that frequently approach that number call for 4 vCPUs and 8 GiB of memory per server, with 1 GiB more if the Files API is in use.

A dozen agents is far from 128, so her current jobs don't meet that condition. If she grows to checking well over a hundred sites at once most days, they would.